**Q: Checking something: is the anchor activity in the `k12-lesson-differentiation` ELA teacher plan the very same early-finisher task the kids see on their worksheets?**

Yes. The Anchor Activity section of the ELA teacher plan pulls `from_shared: anchor_activity`, which is the same student-facing task printed on every student material. On the worksheets it appears under the heading "If you finish early", as an identical block on all three tiers.

The teacher plan from the `k12-lesson-differentiation` skill adds one thing that students don't see: a single teacher-only line. That line says when to deploy the activity and why it requires genuine ELA thinking.